Priya's team wrote a forty-step release procedure into `CLAUDE.md`. Claude Code loads that file into every session, so when she asks Claude to fix an off-by-one bug, the whole procedure comes along and takes some of Claude's attention.

Moving the procedure into a skill solves this. A Claude Code skill is a procedure or piece of team knowledge saved at `.claude/skills/<name>/SKILL.md`, and it costs less context than `CLAUDE.md` for material like this. For a skill that Claude is able to start on its own, each session shows Claude just the name and the description. Claude reads the full file only when the task at hand calls for it.

After the move, Priya's bug fix carries the skill's name and description, while the forty steps stay unread until a task needs them.